**The capability offer in the legal-clinic plugin**

The legal-clinic plugin in Anthropic's claude-for-legal GitHub repository serves law school clinics, where students supervised by professors provide free legal services. Its cold-start-interview skill is the professor's setup interview, and it produces a practice profile, the configuration file that the other skills read. Once that profile is written, the skill tells Claude to ask, "Want to see what I can help with?" If the professor says yes, Claude is to show a specific list of what the plugin does best.

One offer is meant to answer two problems: the supervisor does not know what to do first, and does not know what the plugin can do. Claude is told to skip the step if the supervisor already named a concrete first task during the interview.

The list has six entries:

- `/legal-clinic:client-intake` walks a student through a practice-area-specific intake on a new case, with red-flag spotting and conflict checks.
- `/legal-clinic:client-letter` drafts a plain-language client letter at a 6th-grade reading level, such as an appointment confirmation or status update. The student edits it and the supervisor approves it.
- `/legal-clinic:memo` builds an IRAC memo scaffold, giving a student the structure and research-gap list for a case memo. Its pedagogy default is "guide."
- `/legal-clinic:deadlines` tracks deadlines across the active docket, for example what is due in the next 14, 7, 3 or 1 days, with warnings per the clinic's cadence.
- `/legal-clinic:ramp` onboards the semester's students to the clinic's procedures, tools and case-handling norms.
- `/legal-clinic:semester-handoff` builds per-case transition memos for the incoming cohort.

The list ends with a suggested first step: the professor runs `/ramp` personally, to see what students will see at the start of the semester.